**Q: New to this: what does one "entry" stand for when I list Claude rate limits, and can I ask for only one kind?**

An entry in a Rate Limits API response stands for one rate limit group. For models, a group bundles several versions under a single set of limits, so one entry might cover `claude-opus-4-6`, `claude-opus-4-7` and `claude-opus-4-8` together, among others. The remaining groups cover the Message Batches API and the web search tool.

To narrow the list, use the `group_type` query parameter, which restricts the response to one group type. An entry's own type appears in `group.type`, for example `model_group` for models or `batch` for batches.